The `status` field of a `tool_result` block, used by async tools in the Claude Messages API, accepts exactly three values: `"running"`, `"completed"` and `"failed"`. Any other value returns the 400 error `Input should be 'running', 'completed' or 'failed'`. Batch processing doesn't support async tools, so a batch request with a `status` field ends with an `errored` result instead of a 400.

```json
{
  "type": "tool_result",
  "tool_use_id": "toolu_example",
  "status": "running",
  "content": "The job has started."
}
```